**Q: I'm following the Claude and MongoDB RAG cookbook, and there's a line with empty curly braces just before the data load. I assume it only checks the connection, so is it safe to run on my own collection?**

That line deletes data. In the Claude Cookbook tutorial "How to build a RAG system using Claude and MongoDB" (published March 6, 2024), this Python PyMongo call runs before ingestion:

```python
collection.delete_many({})
```

It removes every existing record in the MongoDB collection that `collection` points to. The tutorial does this on purpose, so that ingestion starts with a fresh collection, in its case `hacker_noon_tech_news` in the `tech_news` database. If you point `collection` at one that holds records you want to keep, those records are deleted too.